# How the Claude apps gateway arrives at the spend figure a developer sees

The Claude apps gateway can cap each developer's spend per day, week, or month. To do so, it runs a usage meter that prices every response from its token counts. The result is an estimate in US dollars, and one number serves two purposes: the gateway enforces the cap with it, and Claude Code displays it to the developer. For billing, reconcile against your provider's usage reporting.

Prompt length can change the price. Claude Haiku 5.5's list price includes a higher rate for prompts above a token threshold. On a gateway server running Claude Code v2.1.293 or later, a Haiku 5.5 request that crosses the threshold is priced at the higher rate in its entirety. Input tokens, cache reads, and cache writes all count toward the threshold. A matching row in the gateway's `pricing.overrides` setting takes precedence: its rates hold for short and long prompts alike, except when the row sets `long_prompt`.

The estimate reaches Claude Code by two routes:

- **Percentage and warnings** come from the `anthropic-ratelimit-unified-*` headers, which the gateway attaches to every successful `/v1/messages` response for a developer who has a cap.
- **Dollar amounts** come from a separate request that Claude Code makes to the gateway. With v2.1.284 or later on both the developer's machine and the gateway server, the **Spend limit** bar in `/usage` reads like "$271.40 / $500.00 spent this month", and the status line script receives those amounts along with the cap's period.

Setting `CLAUDE_CODE_DISABLE_NONESSENTIAL_TRAFFIC` does not stop the dollar-amount request. Versions before v2.1.295 did skip it under that variable, which left only the percentage and the reset date in `/usage` and the status line.